Unit tests for an elevator-service company's dispatch agent need an expected number of outgoing messages per request. The agent reads fault codes and takes cars out of service through the company's own functions, and the tester has assumed one reply each time.

The count varies. In Anthropic's Managed Agents, each `agent.custom_tool_use` event (a request for the client to run one of its own tools) carries `evaluated_permission`, and that value decides what the Python client posts through `client.beta.sessions.events.send`:

- `"allow"`: one event, `user.custom_tool_result`.
- `"ask"`, approved: two events, first `user.tool_confirmation` with `"result": "allow"`, then `user.custom_tool_result`.
- `"ask"`, rejected: one event, `user.tool_confirmation` with `"result": "deny"`.
- Evaluated as deny: no events, since the server answers the call itself.

A supervisor refusing a shutdown therefore produces one sent event, while a call that was already evaluated as deny produces none.